The catalog behind Claude Platform's tool search tool is built from tool names, tool descriptions, argument names and argument descriptions. A search issued by a Claude 4.5 or later model covers all of these, so a name is only one of the places a match can come from. In the definition below, the description text and the argument name `location` are searchable along with `get_weather`.

```json
{
  "name": "get_weather",
  "description": "Get current weather for a location",
  "input_schema": {
    "type": "object",
    "properties": { "location": { "type": "string" } },
    "required": ["location"]
  },
  "defer_loading": true
}
```